`session.status_idled` is a webhook event name in Claude Managed Agents, and it is an example of a name that differs from the one used on the event stream. Some webhook names diverge in this way, so the two sets of names are not interchangeable. The webhook events also include `session.budget_reached`, which relates to the session `budget`, the hard cap on one session's list cost. Webhooks are documented at `/managed-agents/webhooks`.